Before approving Claude's help on bot-opened updates, a release manager named Ibrahim asks one question: in which cases could code that Claude wrote reach the main branch without a human looking at it?

For PR Steward, the Claude feature that pushes commits to pull requests, a fix can merge before any person reads it in cases such as these:

* `allow_auto_merge: true` is set under `steward:` in `.claude/skills/steward/SKILL.md`
* A person starts PR Steward on a pull request that has GitHub's auto-merge on
* Auto-merge is turned on after PR Steward starts
* The bot merges its own pull requests

The repository's branch rules decide whether the fix needs a review first. Ibrahim can require an approval on the default branch, require a new one after a push, and keep the Claude GitHub App off the ruleset's bypass list.